The only programmer at a regional restaurant group has been handed a drive full of supplier contracts and two requests: condense each one, and let managers ask which contract answers a given question. He understands the idea in outline but learns best from working code.

One resource covers both requests, the summarization recipe in the Claude Cookbook: https://platform.claude.com/cookbook/capabilities-summarization-guide. It presents a fully implemented, code-based example of using Claude to summarize contracts, which matches the first request.

For the second, the same recipe has a section on summary indexed documents, with further details and its own code-based example. That is an advanced retrieval-augmented generation (RAG) approach in which Claude first produces a concise summary of each document and afterward ranks each summary's relevance to the query. He can read the contract example first and then move to that section for the question feature.